To alert a team the moment an agent stalls for lack of funds, a client reading a Claude Managed Agents event stream needs one dependable signal. The signal is the third and final event of the budget pause, and it arrives immediately after a `session.usage` snapshot every time, so the alert can quote the cost that was just reported. Look for `session.status_idle` carrying `stop_reason: budget_reached`, which states that the session as a whole is paused at its cap.